Beatriz administers Claude Desktop on 3P for a property management company. The add-on she copies to each computer connects Claude to a maintenance system with tools that read work orders and tools that close them. She wants to decide how each tool may be used, and she is looking for somewhere to write those rules beside the server's address.

The file she is editing is the `.mcp.json` of a plugin in the organization plugins directory (`org-plugins/`), the system-wide folder that Claude Desktop loads plugins from. That file lists the plugin's MCP servers, but it can't set a `toolPolicy`, so tool permissions have no place in it.

Beatriz sets the tool permissions for the plugin's MCP servers in her organization's managed configuration instead. The `.mcp.json` file keeps only the server entries, such as the `type` and `url` of the maintenance server.